GTKmm, the C++ wrapper for GTK, is the application layer in the Linux GTK architecture described by the partner-built Zoom plugin in anthropics/knowledge-work-plugins. The GTKmm application sits above the native Zoom SDK, `libvideosdk.so`, and talks to it through direct C++ calls. Inside the application, three pieces divide the work: GTK widgets such as `Gtk::Window` and `Gtk::Box` form the interface, Glib signals handle events, and SDL2 renders the video.